**Formatting `issuer` in `bootstrapOidc`**

`issuer` identifies the OpenID Connect provider in Claude Desktop's `bootstrapOidc` object (since 1.10628.0), which configures sign-in to an organization's bootstrap server. Enter the provider's discovery URL with `/.well-known/openid-configuration` left off. Check the `issuer` value inside the discovery document too: if it ends with a slash, end this attribute with a slash. For a placeholder discovery URL of `https://idp.example.com/.well-known/openid-configuration` whose document lists the issuer with a trailing slash, the attribute is:

```json
"issuer": "https://idp.example.com/"
```